Ambiguous has a free offer for small teams, according to its plugin listing in the Claude marketplace. The listing states that teams of up to five can use all 17 apps for free. Those apps are the productivity apps that make up the Ambiguous workspace for human-AI collaboration, among them Docs, Mail, Chat, Sheets, CRM and Calendar.